**Our review prompt has said "don't nitpick" for ages and it never caused trouble. On Claude Opus 4.8 the small bugs have vanished from the reports, though what remains is accurate. What's going on?**

Claude Opus 4.8 might be taking your instruction more seriously than earlier models did. Given phrases such as "only report high-severity issues," "be conservative," or "don't nitpick," it might examine the code just as thoroughly, identify the bugs, and then withhold findings that it determines fall below the bar you set. Lower-severity bugs are especially affected.

The depth of investigation stays the same, while fewer investigations turn into reported findings. Precision, the fraction of reports that are real bugs, typically goes up. Measured recall, the fraction of real bugs that get reported, can go down even though the model's bug-finding ability has improved.